Kwame leads a payments team and wants Claude to check pull requests for security holes without anyone having to ask in a comment. He searches the workflow settings for a switch that turns this behavior on and cannot work out what to set.

He does not need to set a mode. Claude Code Action, the GitHub action for pull requests and issues, detects its mode automatically from one input. With a `prompt` input it runs in automation mode and executes immediately, without waiting for @claude mentions. Without a `prompt` input it runs in interactive mode and waits for @claude mentions in comments.

```yaml
# Automation mode - runs automatically
prompt: "Review this PR for security vulnerabilities"
# Interactive mode - waits for @claude mention
# (no prompt provided)
```

Kwame adds the `prompt` line. A team that wants Claude to respond only when tagged leaves it out.